**Does Dx Winforms connect to anything at DevExpress, or is it skills only?**

It does have a connection. Dx Winforms, the plugin that DevExpress makes for the Claude marketplace, includes a component named Dxdocs, and Dxdocs connects to api.devexpress.com. It appears among the plugin's included items next to the skills for DevExpress WinForms controls, such as devexpress-winforms-accordion, devexpress-winforms-ai-chat, devexpress-winforms-charts, devexpress-winforms-data-grid, devexpress-winforms-editors and devexpress-winforms-layout. So the plugin contains both things: skills that each cover a family of controls, and the Dxdocs connection to the api.devexpress.com host.